Last week Grace, a freelance designer, switched off her asset library connection in Claude Code while working on an unrelated job. Today she asks Claude to fetch a logo, and the tool result reads:

```text
MCP server "<name>" is disabled — re-enable it via /mcp to use its tools
```

The asset library is an MCP server, a program that supplies tools to Claude, and it is still turned off. Claude called one of its tools anyway. Claude Code didn't connect to the server, so the tool didn't run, and Claude received this text in place of a result.

What Grace does depends on her intent. If she meant to keep the server off, no action is needed. Since Claude needs the server's tools to fetch the logo, she types `/mcp` at the Claude Code prompt and turns the server back on.